A moving company is porting its AI quote assistant from a Python prototype to the Java backend. The developer has the prototype in one window and a working cURL request in another, and he is producing Java by converting field names to camelCase and adding `Params` wherever it looks right.

That method is unsafe for Claude Managed Agents. Java SDK bindings should not be extrapolated from cURL request shapes or from another language's SDK. The Java names are specific: limited networking for an environment is `BetaLimitedNetworkParams`, an agent's toolset is `BetaManagedAgentsAgentToolset20260401Params`, and calls run through the beta namespace, as in `client.beta().agents().create`.

Whenever he needs a class, method, namespace, field or behavior that he hasn't seen in Java, he should look it up in the Anthropic Java SDK repository or on the relevant docs page, and copy the name exactly as it appears there.